A newsroom's publishing agent authenticates to the content system through a request header, and it also posts long article drafts to that same host. Ravi, the developer, wants the real key filled in for the header and never in the posted text.

An `environment_variable` vault credential, whose secret replaces a placeholder in the agent's outbound requests, accepts an optional `injection_location` object for this. It controls where in the request the secret may be substituted. The boolean `header` covers the placeholder appearing in a request header value, and the boolean `body` covers it appearing in the request body. Ravi sends this to the Claude API's beta endpoint `POST /v1/vaults/{vault_id}/credentials`:

```json
{
  "auth": {
    "type": "environment_variable",
    "secret_name": "CMS_API_KEY",
    "secret_value": "THE_KEY",
    "networking": {"type": "limited", "allowed_hosts": ["api.example.com"]},
    "injection_location": {"header": true, "body": false}
  }
}
```

Both booleans are optional, and he sets each one explicitly.